# Decision Guide: Is a `FederationRuleMatch` Sufficient?

In the Claude API's federation rules, which belong to workload identity federation, the `FederationRuleMatch` object determines whether an incoming JWT (JSON Web Token) qualifies. The object must include at least one of `subject_prefix`, `claims` or `condition`, with some exceptions. The questions below test a match against that requirement.

**Does it have a `subject_prefix`?** That meets the requirement, unless the value is wildcard-only, like `*`. A wildcard-only prefix does not count, so `claims` or `condition` is then needed.

**Does it have a `condition`?** If so, the requirement is met.

**Does it have `claims`?** This field counts, with one exception. An `iss` entry that equals the issuer's own `issuer_url` narrows nothing, so that entry does not satisfy the requirement.

**Does it have only `audience`?** That is not sufficient. The match still needs one of the three qualifying fields.

**What happens when several fields are set?** The JWT has to pass all of them. If a match populates both `subject_prefix` and `audience`, for example, a token that passes only one of the two does not qualify. Fields left out of the match are skipped.

**Which endpoints read or change an existing rule?** Both operations use one path, and both require an OAuth access token with the `org:admin` scope:

```
GET  /v1/organizations/federation_rules/{federation_rule_id}
POST /v1/organizations/federation_rules/{federation_rule_id}
```

GET retrieves that single rule, and POST updates it.